**Q: We have Windows, Mac, and Linux machines on one Claude Desktop on 3P configuration. How do I point a managed MCP server at a token helper that lives in different places?**

Keep a single `managedMcpServers` entry. The Windows path goes in `headersHelper`, the key naming the executable that prints request headers, with every backslash doubled in JSON. The macOS and Linux paths go under `platformOverrides`, where macOS is called `darwin`.

```json
{
  "name": "ticketing",
  "transport": "http",
  "url": "https://tickets.example.corp/mcp",
  "headersHelper": "C:\\Program Files\\Corp\\corp-sso-token.exe",
  "platformOverrides": {
    "darwin": { "headersHelper": "/opt/corp/bin/corp-sso-token" },
    "linux": { "headersHelper": "/opt/corp/bin/corp-sso-token" }
  }
}
```

Update the macOS and Linux devices first, because Claude Desktop versions from before `platformOverrides` use the entry's own values on every device.